**Unreadable thinking blocks are dropped without charge**

Developers who move a running Messages API conversation onto or off Claude Opus 5.6 may wonder whether reasoning written by the other model adds cost. Any thinking block (a block of model reasoning) that the current model is unable to read gets removed by the API, and you aren't charged for it. The rule for such a model switch is therefore to keep sending the full history.